A parcel-locker company has a Go service that chats with couriers and a Java service that chats with recipients. Both rebuild and send the entire history on every message, and long chats have become slow to start replying.

Message threads, a beta Messages API feature, keep the conversation on the server briefly so that later requests carry only new messages. Both SDKs have a helper that adds the `message-threads-2026-08-12` beta header, creates the thread on the first turn and keeps the history in memory. Each takes typed params.

Go (`github.com/anthropics/anthropic-sdk-go/v2` v2.2.0 or later) types both calls:

```go
client.Beta.Messages.NewThread(anthropic.BetaMessageThreadCreateParams{...})
thread.Send(ctx, anthropic.BetaMessageThreadSendParams{...})
```

Java (3.2.0 or later) uses a builder, then sends a string:

```java
client.beta().messages().thread(ThreadCreateParams.builder()...build())
thread.send("...")
```

The history lives only in memory, so a service whose chats must survive a restart keeps its own copy.